Preparing to evaluate Claude on a classification task involves two steps, and building a strong input prompt is not the second one. In the recorded run of Anthropic's Claude Cookbook guide on retrieval augmented generation (July 2, 2024), the judge, Claude 3.5 Sonnet, rejected an answer that named prompt building as step two. The expected steps were developing test cases and then consulting Anthropic's guide to developing test cases.